In the `dsar-response` skill of Anthropic's privacy-legal plugin, each exemption that Claude proposes for a Data Subject Access Request (DSAR) must carry an explicit note. Its wording is: "proposed — requires attorney review before asserting. Regulators scrutinize blanket exemption claims, so the attorney narrows this list; the skill does not." The requirement belongs to Step 4 of the workflow, the exemption analysis.